The formatting standards of the Pitch Agent's pitch-deck skill, published by Anthropic in anthropics/financial-services, call for identical formatting of all bullets within one box or section of a slide. That means the same bullet symbol throughout, unless symbols are intentionally differentiated, the same indent level for all primary bullets, the same bullet size, the same spacing between bullet and text, and the same font size for text at the same level.